**Counting added and removed lines for a team summary**

Every evening, engineering manager Dalia posts a summary of what her team's Python agent changed: file name, lines added, lines removed, and which GitHub repository. A shell script currently gathers those numbers after the fact.

With the Claude Agent SDK for Python, the output of the `Edit` tool, which replaces text in a file, can carry this as `gitDiff`, a git diff summary for the file. It contains `filename`, a `status` of `"modified"` or `"added"`, the integers `additions`, `deletions` and `changes`, the `patch` string, and `repository`, the GitHub owner/repo when available.

`gitDiff` is optional and `repository` can be None, so her code guards against both:

```python
def summarize(output: dict) -> str | None:
    diff = output.get("gitDiff")
    if diff is None:
        return None
    repo = diff.get("repository") or "unknown repo"
    return (f"{repo} {diff['filename']} ({diff['status']}): "
            f"+{diff['additions']} -{diff['deletions']}")
```